`ant auth login --scope org:admin` is one of two ways to obtain the OAuth access token that the Claude API's beta federation rule endpoints require:

```
ant auth login --scope org:admin
```

The token needs the `org:admin` scope. The other source of such a token is a workload identity federation (WIF) rule. An Admin API key is no substitute, since the endpoints under `/v1/organizations/federation_rules` do not accept one.